Using her personal key, a new hire at a legal intake form builder can see the list of URLs that receive Anthropic's organization alerts. When she tries to point one at the staging server, the change isn't allowed.

Her organization role explains the difference. For organization webhooks, which are in beta on the Claude API (header `webhooks-2026-10-07`), a personal key, a service account key or an `org:admin` access token gets its permissions from the account's role:

| Request | Role |
| --- | --- |
| List or get endpoints | `developer` or `admin` |
| Create, update or delete endpoints | `admin` |
| Replace a signing secret | `admin` |

She has `developer`, so reading works and updating doesn't. An account with `admin` can make the update, and so can an Admin API key, which can make every management request. An `org:admin` token scoped to a non-default workspace can make none.